**Where the self-hosted sandbox pieces for Managed Agents live**

To run self-hosted sandboxes for Claude Managed Agents, look in the repository of `ant`, the Claude Platform's official command-line tool. The components are packaged as their own Go module, distinct from the CLI's module, and have a dedicated README. In the `anthropics/anthropic-cli` repository, the directory that contains them is `sandboxes/`.